A person's email address or display name can change over time, so joining Compliance API records to SIEM (security information and event management) events calls for a key that is unaffected by such edits. The key should also read the same in all activity payloads and on all Compliance API endpoints. The opaque account identifier `user_id` meets both needs, so choose it over `email_address` as your primary join key.